Tomás runs operations for a small online shop with several target environments, each with its own settings. He doesn't want a near-identical Claude Code command for every one of them.

The "Configuration-Driven Deployment" pattern, from the command-development skill in Anthropic's plugin-dev plugin, needs only one. It places the command's first argument, `$1`, inside the path of a file reference, so the config file is chosen dynamically by what the user types. `@` references the file, and `${CLAUDE_PLUGIN_ROOT}` keeps the path to the plugin's files portable. From `commands/deploy.md`:

```markdown
---
description: Deploy application to environment
argument-hint: [environment]
allowed-tools: Read, Bash(*)
---

Deployment configuration for $1: @${CLAUDE_PLUGIN_ROOT}/config/$1-deploy.json
```

Tomás keeps one JSON file per environment in the plugin's `config` folder, each named after the environment followed by `-deploy.json`. Typing `staging` as the argument would point at `config/staging-deploy.json`.